**Commits from my Claude Code web sessions carry a claude.ai link. I believe there's a setting that drops it. Am I right?**

You are. The setting is `attribution.sessionUrl`, and Claude Code added it in version 2.1.183. Its purpose is to omit the claude.ai session link from both commits and pull requests. It applies to two kinds of session: web sessions and Remote Control sessions. If you want commits and PRs from those sessions to go out without the session link, `attribution.sessionUrl` is the setting to change.